`seedance-2.0-r2v`, the Seedance 2.0 Reference-to-Video model, should not be swapped for `seedance-2.0-i2v` merely because a script seems "short enough". That instruction to Claude comes from the QuickDesign skill, part of the quickdesign plugin in anthropics/claude-plugins-community. The skill's reasoning is that R2V handles a 4–15 second single shot just as well as multi-segment work, and it claims R2V has strictly more capability than the i2v model.